An Orla connection to Claude, made through the Orla connector in the Claude marketplace, takes no agent seat in the user's Orla plan. It is also revocable. Orla's listing says that the user can revoke it at any moment, and it names the place where this is done: the Agents screen in Orla, the bookkeeping service whose books the connection opens.